**Do I have to update every Slack channel individually, or can the Claude Tag API change things for a whole workspace?**

You can work at the workspace level. The Claude Tag API (beta, Claude Enterprise plan) offers three workspace endpoints under `https://api.anthropic.com/v1/organizations/claude_tag`:

- `GET /slack_workspaces` lists your workspaces.
- `GET /slack_workspaces/{id}` reads one workspace's settings.
- `POST /slack_workspaces/{id}` changes a workspace's settings, and its channels inherit them.

A workspace accepts the same settings as a channel, apart from `reply_mode`. To see what actually applies in a given channel after a workspace change, read the channel with `GET /slack_channels/{id}?include_inherited=true`. In that response, `settings` contains the values in effect and `sources` shows where each one comes from. The two `GET` endpoints need a key with `read:claude_tag`, and the `POST` needs `write:claude_tag`.